The `product` dimension of `GET /v1/organizations/analytics/usage`, the Claude API's beta token usage endpoint, names the product surface that produced the usage. Values include `chat`, `claude_code`, `cowork`, `office_agent`, `claude_in_chrome`, `claude_design`, `claude_tag`, `chat_cowork_unified`, `claude_meetings`, `science` and `cc_security_autopatch`. Of these, `claude_tag` is Claude Tag, the Claude product in Slack, `science` is Claude Science, and `cc_security_autopatch` is work Claude Security runs for the organization. A grouped row can be null when its usage cannot be attributed to a known surface, and some unattributed usage is reported as "other".